**Prompt review: a tutoring assistant on Claude Opus 4.8**

The assistant runs on the Claude API at `medium` effort, with adaptive thinking enabled through `thinking: {type: "adaptive"}`. Its long system prompt ends with these lines:

```text
Don't over-explain. Don't ramble. Never repeat yourself.
You keep giving shallow proofs. Try much harder on difficult problems.
```

**Comment on the first line.** Naming a particular fault such as over-explaining is a valid way to prevent it on Claude Opus 4.8. However, all three sentences are prohibitions, and those tend to be less effective than a positive example. Please include a sample tutoring answer of the length you want.

**Comment on overall length.** The chat window depends on compact replies, and a product with that kind of dependency may need prompt tuning on Claude Opus 4.8. A general instruction can accompany the sample:

```text
Provide concise, focused responses. Skip non-essential context, and keep examples minimal.
```

**Comment on the second line.** This prompts around a problem that effort should solve. Effort tunes intelligence against token spend, and under-thinking on hard workloads at `medium` calls for a higher level first. Move proof questions to `high` or `xhigh`, and add direct prompting afterward if finer control is still needed.

**Comment on slow replies to easy questions.** You reported that Claude Opus 4.8 thinks even before trivial answers. A large or complex system prompt can make that happen, and the trigger is steerable. Add guidance saying that thinking costs latency, that it belongs only where it meaningfully improves the answer (typically multistep reasoning), and that a direct reply is the choice when in doubt. Measure how this edit affects performance before merging it.